# Reference: the Tres Finance upsertRule input

The `tres-erp-rule-suggestions` skill of the TRES Finance plugin applies ERP rules through the `upsertRule` mutation on the tres-finance MCP server. Its input has six top-level fields: `type`, `identifier`, `name`, `accounts`, `filters` and `isIgnore`.

```json
{
  "type": "CUSTOM_RULE",
  "identifier": null,
  "name": "ETH Inventory",
  "accounts": {
    "inventory": {"name": "Digital Assets", "value": "uuid", "type": "asset"},
    "income": null,
    "expense": null,
    "fee": null,
    "gain": null,
    "loss": null,
    "unrealizedGainLoss": null
  },
  "filters": {
    "assetClassNames": [{"id": "Ethereum#verified", "name": "Ethereum", "symbol": "ETH", "isVerified": true, "assetClassId": null}],
    "wallets": [],
    "senders": [],
    "recipients": [],
    "platforms": [],
    "tags": [],
    "actions": [],
    "contracts": [],
    "specificIds": [],
    "walletTagsSenders": [],
    "walletTagsRecipients": [],
    "financialActionGroups": [],
    "contactGroupsSenders": [],
    "contactGroupsRecipients": [],
    "isInternalTransfer": null,
    "fromDate": null,
    "toDate": null
  },
  "isIgnore": false
}
```

**accounts.** Each of the seven keys is either null or an object with `name`, `value` and `type`. They correspond to the seven account fields that a rule can set: `inventory_account`, `income_account`, `expense_account`, `fee_account`, `gain_account`, `loss_account` and `unrealized_gain_loss_account`. The skill identifies accounts by the UUID that `chart_of_accounts.txt` shows in parentheses after each name.

**filters.** Fourteen fields are arrays, from `assetClassNames` through `contactGroupsRecipients`. Three more, `isInternalTransfer`, `fromDate` and `toDate`, are null in this example. An `assetClassNames` entry holds `id`, `name`, `symbol`, `isVerified` and `assetClassId`.

**Origin of the values.** The input is mapped from `rules.json`, the skill's array of rules with `name`, `conditions`, `accounts` and `is_ignore`. That file lists only condition keys that have values, while the mutation input above spells out empty filters. A rule marked `"is_default": true` is created as `type: "DEFAULT"`. One marked `is_ignore: true` is an ignore rule, whose matching transactions stay out of the journal.